# Signing in with Claude: the discovery document and what it describes

Signing in with Claude lets an app identify a person through their Claude sign-in. It is a Beta Service, meaning prerelease software that Anthropic provides under the developer's agreement (the Commercial Terms of Service, for example) and the Service Specific Terms. Endpoints, parameters, and behavior may all change while the beta runs, and the feature might not be suitable for production use.

A discovery document is a published description of the server's endpoints and supported options. The one for signing in with Claude is located at:

```
https://identity.anthropic.com/users/.well-known/openid-configuration
```

It names the issuer, the key set, and three endpoints:

| Field | Value |
| --- | --- |
| `issuer` | `https://identity.anthropic.com/users` |
| `jwks_uri` | `https://identity.anthropic.com/users/jwks.json` |
| `authorization_endpoint` | `https://auth.claude.com/oauth/authorize` |
| `pushed_authorization_request_endpoint` | `https://auth.claude.com/v1/oauth/par` |
| `token_endpoint` | `https://auth.claude.com/v1/oauth/token` |

Two hosts are involved. The issuer and the signing keys are under `identity.anthropic.com`, while the three endpoints are under `auth.claude.com`. An app should retrieve the signing keys from `jwks_uri` and not embed them in its code.

Several protocol options have a short list of values. The supported response type is `code`, the response mode is `query`, and the code challenge method is `S256`. Two grant types are listed: `authorization_code` and `refresh_token`. The field `authorization_response_iss_parameter_supported` is `true`.

Much of this machinery is common to sign-in and to Linked billing, another flow for OAuth apps. The two share endpoints, client authentication, token requests, lifetimes, and redirect URI rules, which the "OAuth endpoints and parameters" reference covers. When that shared reference disagrees with a rule written specifically for sign-in, a sign-in request follows the sign-in rule.